**Q: Our MCP stdio server crashed with a few calls pending. What should the client do, and what survives?**

A: The client SHOULD restart the server when its process exits unexpectedly. In specification version 2026-07-28 of the Model Context Protocol (MCP), the protocol is stateless, so requests that were in flight over the stdio transport are simply lost, and the client can retry them against the fresh process. Subscriptions don't carry over either. Any `subscriptions/listen` streams that were active before the crash must be re-established after the restart. A recovery routine therefore relaunches the subprocess, re-establishes the subscription streams, and retries the lost requests that the client still needs.